Three browser tabs show three nearly identical tables for a car-rental chat agent. The developer cannot tell which run each belongs to, and long case text pushes everything useful below the fold.

A hand-written page in Claude's eval and hillclimb workflow, built in addition to the generated `report.html`, should say what it is at the top. The header lists the flow (the named run folder, `.claude/hillclimb/<flow>/`), cases x reps (test cases times repetitions), the grader and the model, whichever of these exist yet. It adds the build time and one plain sentence on what the page shows, for example "Each variant's score per rental scenario." A page made before a grader exists leaves that item out. If a score appears, the top also states what it measures and which way is better.

For the scrolling problem, anything long is collapsed by default.